**Claude Haiku 5.5 and forced tool calls**

Claude Haiku 5.5 (`claude-haiku-5-5`) is one of the models that accept forced tool calls on the Claude Messages API. With a tool named `get_weather` defined in the request, this `tool_choice` value makes the model call it:

```json
{
  "tool_choice": { "type": "tool", "name": "get_weather" }
}
```

One restriction spans all Claude models: manual extended thinking, which is turned on with `thinking: {"type": "enabled"}`, rules out forced calls. A request in that mode should use the `auto` type and explain in the prompt when to use the tool.